`/new-leads` is a slash command that comes with Windsor.ai for CRM, a plugin in the Claude marketplace for customer relationship management (CRM) data. It shows the new leads and contacts of the last 7 days, with their source, owner and stage. The command also shows the leads that have no follow-up yet.